An operations engineer tracks token use for a log analysis agent on `claude-opus-5-6`. She estimates output from the visible text of each response, and her figure comes in below what the Claude API reports.

Progress updates can account for part of the gap. These beta notes, which Claude writes as `thinking` blocks before tool calls, are returned as summaries of normally a sentence or two. The note itself counts toward `usage.output_tokens` at its full length, so measuring the summary undercounts it.

Looking in `thinking_tokens` won't reveal the notes either. Although an update arrives in a `thinking` block, the note isn't part of `thinking_tokens`. Her dashboard should read `usage.output_tokens` for the output total and should not treat `thinking_tokens` or the displayed text as a measure of the updates.